"AI Fluency for creative work" on Claude Academy makes a structural observation about its two lenses. As production constraints (the baseline costs of making work) fall, the dimensions of the Creative Value Lens matter more, not less. Those dimensions are Creative Expression, Human Connection, and Distinctiveness. Once baseline output is cheap, what sets work apart is what it is for and what makes it specific.